Writing a tool's input schema by hand is avoidable when a Go struct already lists the fields. A `jsonschema_description` tag gives each field its description, and the `github.com/invopop/jsonschema` package reflects the struct into a schema, with additional properties disallowed and `DoNotReference` turned on. Moving the resulting properties and required list across produces the `anthropic.ToolInputSchemaParam` that the Anthropic Go SDK uses for a tool's `InputSchema`.

```go
type GetCoordinatesInput struct {
	Location string `json:"location" jsonschema_description:"The location to look up."`
}

func coordinatesSchema() anthropic.ToolInputSchemaParam {
	r := jsonschema.Reflector{AllowAdditionalProperties: false, DoNotReference: true}
	schema := r.Reflect(GetCoordinatesInput{})
	return anthropic.ToolInputSchemaParam{Properties: schema.Properties, Required: schema.Required}
}
```